Legal Brain Agent, a plugin on the Claude marketplace that searches a Japanese legal database, produces answers that users can then build on. Based on those answers, users can draft documents directly within Claude. The listing's examples are legal documents, reports for executives, negotiation materials and internal regulations. Legal documents (法的書面) appear in the Japanese description, while the English description names the other three.